**Q: My understanding is that when Claude writes to CAISey under the Claude for Financial Advisors plugin, it isn't supposed to say it's Claude or describe the schema it's filling. Correct?**

A: Correct. The rules in `ask-caisey.md`, part of Anthropic's Claude for Financial Advisors plugin, tell Claude to ask CAISey, CAIS's assistant, plainly and politely, as an advisor would. A question never mentions the plugin, a skill, a schema (the set of fields the read was handed), Claude, or how the answer will be read. A separate rule in the same list says: "Never ask for terms, disclaimers or disclosures." Each question becomes part of the signed-in advisor's own CAISey history.